An on-call engineer keeps getting paged for the same failure: a job feeds more material into a request than the model will accept, and the whole run dies. He wants evidence that this class of error can be removed rather than merely reduced.

OffDeal reported that result. At the AI-native investment bank, this failure, called context overflow, had been a persistent source of broken workflows. Anthropic's case study says that after OffDeal moved to the Claude Agent SDK, failed API calls from context overflow dropped to zero overnight. CEO Ori Eldarov said: "We basically never ran out of tokens after that. We just stopped getting that error." The Agent SDK has built-in context management, including subagent orchestration and automatic compaction, which took the place of OffDeal's earlier practice of packing the full context into each call.